**The connection check passes, but every message fails**

At a logistics firm, the help desk gets a wave of tickets: staff type into Claude Desktop and each message errors out. The network engineer presses Test connection and sees it pass, so he suspects everything except the company proxy.

The proxy's certificate is the thing to inspect. In a breaking change, Claude Desktop v19.28495.1 (2026-12-15) made sessions refuse trusted root and intermediate certificates that aren't marked as a certificate authority, or that are limited to another use. When a proxy or gateway depends on such a certificate, every message fails even though Test connection passes, so a passing test doesn't rule out this cause.

The repair has two steps, in this order. He installs a reissued certificate, and then he removes the old copy.